**Diagnosing a failed browser sign-in on Claude apps gateway**

A browser sign-in to a self-hosted Claude Code gateway can fail in two places. Getting as far as the identity provider and then returning with an error means the cause is recorded in the gateway's audit log, for example `email domain not allowed`. Never arriving at the identity provider suggests that the redirect URI registered there differs from `https://<gateway>/oauth/callback`, which it must match exactly. Success looks like a code confirmation, the provider's sign-in page, and a signed-in confirmation back on the gateway. Operators run this test, the third Claude apps gateway check, by opening the `verification_uri_complete` URL from the device authorization response.